`download.body()` provides the content of a Managed Agents session file fetched with the Anthropic Java SDK. The `download` object comes from `client.files().download(entry.id())` and is opened in a try-with-resources block. Note the namespace: upload and list use `client.beta().files()`, while this call has no `beta()` in it. `Files.copy` writes the body to a path named after the file ID, with `StandardCopyOption.REPLACE_EXISTING` as the copy option.

```java
try (var download = client.files().download(entry.id())) {
    Files.copy(download.body(), outDir.resolve(entry.id()), StandardCopyOption.REPLACE_EXISTING);
}
```